A developer running an agent on Claude Managed Agents (beta) may want to know how its settings line up with Anthropic's guide "Secure your Managed Agents deployment". Claude Code can make that comparison given the agent's ID, which you either append to the command or supply when asked. The check belongs to the version of the `claude-api` skill that ships bundled with Claude Code and is invoked like this:

```text
/claude-api managed-agents-secure
```